`docker-compose.scale.yml` changes the server start command in a database restore of self-hosted Claude Managed Agents on Docker Compose. The restore normally starts only the `cma-server` service, leaving sandboxes down while you correct the restored records. A stack that uses `docker-compose.scale.yml` should start its load balancer at the same time, which you do by putting `lb` at the end:

```bash
docker compose up --build -d cma-server lb
```

An old release earlier than 0.16.0 uses its earlier service and command names.